**We have one MCP tunnel on Helm and another on Docker Compose. Are the settings for custom images named the same in both?**

They differ. After you build Claude Enterprise MCP tunnel images that trust your forward proxy's CA, pin each one that you built as follows:

| Image | Helm (`values.yaml`) | Docker Compose (`.env`) |
| --- | --- | --- |
| `tunnel-gateway` | `gateway.image` | `PROXY_IMAGE` |
| `tunnel-client` | `tunnel.client.image` | `TUNNEL_CLIENT_IMAGE` |

Helm splits the reference into two fields, `repository` and `digest`, under the image's key. Place them inside the `gateway` and `tunnel` keys that the file already has. Docker Compose takes one string per variable in the form `<repository>@<digest>`.